Visitors to a science museum type questions into a kiosk backed by Claude Sonnet 5. "What time is the planetarium show?" gets one line. "Why did the dinosaurs die out while birds survived?" gets several paragraphs. The developer wonders whether the uneven lengths signal a bug.

They are expected behavior. Claude Sonnet 5 does not default to a fixed verbosity. It calibrates how much it writes to how complex the task is, which usually means brief replies to simple lookups and longer replies to open-ended analysis. If varying length suits the kiosk, nothing has to change. If the museum depends on a certain style or verbosity, the developer might need to tune the prompt. An instruction like this one lowers verbosity:

```text
Provide concise, focused responses. Skip non-essential context, and keep examples minimal.
```